A data engineer's sandboxed job downloads a large file and processes it as it arrives, reading in bursts. He wants to know how slow it can go before the connection is dropped.

With `tlsTerminate`, Anthropic Sandbox Runtime (srt) closes a tunnel 300 to 360 s after anything last moved, in three situations: its request is not all in, its request is held back for an upstream that takes no more of it, or its client does not take what is queued. A client that keeps reading, slowly or in bursts, loses nothing. The proxy sees reading only as the kernel's send buffer frees up, up to a megabyte or two at a time. So a client taking less than about 5 KB/s of a response larger than the kernel's buffers counts as stopped.